**`/commit-push-pr` dies at the `gh pr create` step. What should I check?**

For this failure, the README of Anthropic's Commit Commands Plugin lists three fixes. `/commit-push-pr` opens the pull request through the GitHub CLI, called `gh`, so the first fix is installing that tool. On macOS use Homebrew, and otherwise see the installation instructions at cli.github.com. The second is authenticating it with your account.

```bash
brew install gh   # macOS
gh auth login
```

The third is making sure that the repository has a GitHub remote. The command's stated requirements point the same way: `gh` must be installed and authenticated, and the repository must have a remote named `origin`.